Part of the wording in a transcript's user turn may have been supplied by Anthropic's servers for Claude, with nothing to flag it, while other server-supplied wording may be absent from the transcript altogether. Both effects are possible in every remote session that a Claude Enterprise organization retrieves through the Compliance API. They come from the text that Anthropic adds to `user` messages.